Three weeks ago, Priya sketched a plan for organizing a neighborhood fundraiser with Claude's help. She is about to start, and her instinct is to paste the whole task list into a chat and let Claude handle all of it.

Claude Academy's AI Fluency course puts a review step first. In the AI Fluency Framework, a project plan contains delegation decisions, which determine the tasks that would benefit from human expertise, from AI capabilities, or from collaboration. Before executing, Priya should pull up her plan and quickly review those decisions. She might keep calls to local sponsors for herself, give Claude the first draft of a volunteer schedule, and write the appeal letter together with it. The plan is not fixed: she is free to refine it based on what she has learned since she wrote it.